Ingrid inherited her company's Claude Code policy from an administrator who left. It contains several lines set to `false` that she doesn't recognize, and she is tempted to delete them to tidy the file.

Those lines have a job. The policy requires Bash sandboxing, which limits where Claude's shell commands can write and which hosts they can reach. Eight of its keys are settings that loosen sandboxing, and setting them to `false` in managed settings keeps them turned off:

```json
{
  "sandbox": {
    "enableWeakerNestedSandbox": false,
    "enableWeakerNetworkIsolation": false,
    "allowAppleEvents": false,
    "allowNestedUserNamespaces": false,
    "allowNewRepositories": false,
    "filesystem": { "disabled": false },
    "network": {
      "allowAllUnixSockets": false,
      "allowLocalBinding": false
    }
  }
}
```

Five sit directly under `sandbox`, `disabled` is nested under `filesystem`, and two are nested under `network`. Ingrid leaves all eight in place so that those loosening settings stay off.